Commuters editing crossword clues on a train lose their connection in every tunnel. When the puzzle app comes back, the agent's feed resumes, but whatever the agent did in the tunnel never shows up.

Claude Managed Agents delivers session events over SSE (server-sent events), which has no replay. A reopened stream starts from "now", so the client fills the gap itself. It reads the full history from `events.list()` before consuming the new stream and skips event IDs it has already handled. In TypeScript, with `handle` as the app's renderer:

```ts
const seenEventIds = new Set<string>()
const stream = await client.beta.sessions.events.stream(session.id)

for await (const event of client.beta.sessions.events.list(session.id)) {
  if (!event.processed_at) continue // still queued
  seenEventIds.add(event.id)
  handle(event)
}

for await (const event of stream) {
  if (!('id' in event)) continue // live preview
  if (!seenEventIds.has(event.id)) {
    seenEventIds.add(event.id)
    handle(event)
  }
  if (event.type === 'session.status_terminated') break
  if (event.type === 'session.status_idle' && event.stop_reason.type !== 'requires_action') break
}
```